A buyer can read every unsent email to a supplier without expanding anything, since these drafts are kept out of collapsed areas. Each supplier has its own card giving its name, the subject line, the complete body and a HELD or SENDABLE status. The recipient is shown too, and the placeholder `[recipient: not on file]` stands in when there is none. The supplier-quote-request skill of Claude for Manufacturing sets this format for the drafts on its bid comparison page.